Imagine three changes to a Claude API workload, all of which have met the eval during a measured latency search. One is kept, one is dropped, and for the third the verdict is can't tell. Despite the different outcomes, their diffs carry an identical label, because the label turns on exposure to the eval and not on success. Winning or losing is recorded by the status in the options table, the search's list of levers looked at. The shared tag for all three diffs is *measured*.